**`kubectl get --raw /openid/v1/jwks` as a WIF repair step**

This `kubectl` command returns a Kubernetes cluster's JWKS, the key set Anthropic uses to validate token signatures in Workload Identity Federation (WIF):

```bash
kubectl get --raw /openid/v1/jwks
```

Rerunning it is the fix for a JWKS key mismatch, the most common Kubernetes-side reason that a token exchange for the Claude API fails. The step applies to a federation issuer in `inline` mode, where the keys were pasted in at registration. Refetch the keys, then update the issuer with the contents of the returned `keys` array.